**Review comments on an internal wiki entry for Resumable Messages**

An engineer drafted a short wiki entry about Resumable Messages, which let a long Messages API response pause and continue in a later request. The reviewer marked four sentences.

> "The feature is generally available on our clouds."

It is in beta. Amazon Bedrock, Amazon Bedrock (bedrock-runtime), Claude Platform on AWS and Microsoft Foundry (hosted on Azure) each offer it for the Messages API, and each has its own list of models. Add that both Bedrock offerings exclude AWS GovCloud and that bedrock-runtime means InvokeModel, never Converse.

> "Under zero data retention (ZDR), each pause adds a retention period."

The reverse is true. Resumable Messages are ZDR-eligible, and under ZDR a pause adds no retention. The reason is that your application holds the resumption token, the value the API returns so the turn can be continued. Mention too that a model's own data retention requirements still apply.

> "To see the partial output, decode the resumption token."

Remove this. The token is opaque, and holding it gives no way to read the output inside. When a response stops inside a block and the stop isn't a `refusal`, read that output from `incomplete_content` or from the block's stream events.

> "Enabling Resumable Messages brings batch jobs and threads under ZDR."

It doesn't. Message Batches and message threads aren't eligible for ZDR, and that holds equally with the feature enabled and without it. The eligibility belongs to Resumable Messages and doesn't carry over to those two features.